When Claude reads a document, an email, or a calendar entry in Claude for M365, that content becomes part of the conversation's transcript, which stays in browser storage on the device. Stored beside the transcript are its title and timestamps, the name, type, and size of each attachment, and, for Excel, Word, and PowerPoint, the path or URL of the document. Conversations are separated by user, by organization, and by Office app. The IndexedDB database that holds them is named `claude-chat-history`.